**Q: Twenty years estimating here. Where does quote-build in Claude for Manufacturing get machine hours, and what happens with an old routing?**

The `quote-build` skill in the Claude for Manufacturing plugin tells Claude to flag capability before any pricing. Hours per operation then come from a labelled ladder of four rungs, in this order:

1. the current routing
2. actuals from closed jobs
3. the confirmed design
4. first principles

Three rules govern the ladder. Setup time and run time stay separate at every rung. A superseded routing is shown but never priced, so an old routing is visible without feeding the number. A value labelled `probable_standard` never outranks rung 3, the confirmed design.